# Exercises with answers: promote it or leave it in bash?

These exercises concern an agent on the Claude API whose harness (the developer's code that handles Claude's tool calls) currently offers only a bash tool. The working rule is to begin with bash for breadth and to *promote* an action to a dedicated tool once you need to gate, render, audit, or parallelize it.

**1. The agent deletes old customer records.**
Promote. Actions that need gating at a security boundary are natural candidates, and reversibility helps to find them. Deleted data is hard to recover, so the harness can hold the call for user confirmation.

**2. The agent emails a weekly summary using `bash -c "curl -X POST ..."`. The team wants to approve each one.**
Promote it to a `send_email` tool. Sending a message is hard to reverse, as are external API calls, and the named tool is easy to gate where the shell command is not.

**3. The agent must ask which of three deployment targets to use, and must wait for the reply.**
Promote, for the sake of rendering. Claude Code treats question-asking this way: as a tool, the question can appear in a modal with options, and the agent loop stays blocked until the user responds.

**4. The agent occasionally counts lines in a scratch file. Nobody needs to approve, display, log, or parallelize this.**
Leave it in bash. None of the four triggers applies.

**5. A colleague wants a dedicated tool for every imaginable action before launch.**
The rule runs the other way. Bash comes first, and promotion follows when a specific need appears.